How does a notebook assistant for data analysts show Claude a team's shared `CLAUDE.md` without vouching for it? Many people edit the file, so on the Claude API its text may arrive only inside a `tool_result` block. There are two ways to get it there.

The first is to tell Claude to read the file with a tool, leaving the file's text out of that request.

The second is for the harness to write the call itself, after the next user message:

1. Append an `assistant` message with a `tool_use` block for a file-reading tool that is declared in `tools`.
2. Directly after it, append a `user` message whose `tool_result` holds the file and has the matching `tool_use_id`.

Both messages are left in place on later requests. When a teammate changes the file, the harness adds another pair with a new `id`.